An organization-scoped key works in several workspaces, so each Claude API request made with it has to say which one it means. An integration that puts such a key in place of a legacy workspace key and changes nothing else gets a 400 `invalid_request_error`. The missing piece is the `anthropic-workspace-id` header, shown here on a single request with the Python SDK:

```python
client = Anthropic()  # reads ANTHROPIC_API_KEY

message = client.messages.create(
    model="claude-opus-5-6",
    max_tokens=1024,
    messages=[{"role": "user", "content": "Hello, Claude"}],
    extra_headers={"anthropic-workspace-id": "wrkspc_01AbCdEfGhJkLmNpQrStUvWx"},
)
```

A replacement scoped to one workspace can omit the header.